Jin manages customer retention for a meal-kit subscription. Many former subscribers have cancelled, and he wants a series of messages to bring them back. He is unsure how to space them, what to send people who respond differently, and when someone should stop receiving the series.

The `/email-sequence` command in the Marketing plugin for Claude designs and drafts multi-email sequences. Its output has full copy, timing, branching logic, exit conditions and performance benchmarks. Timing handles the spacing, branching logic sets the different paths a recipient can follow, and exit conditions define when a person leaves the sequence. The benchmarks give him something to compare results against.

```
/email-sequence
```

What Jin describes is a win-back sequence, one of the types the command is meant for. Others include onboarding, lead nurture and re-engagement.